Getting new prospects into an Apollo.io outreach sequence takes several jobs: finding leads that fit the criteria, enriching them with contact details, creating contact records, avoiding duplicates and enrolling everyone. A single skill chains those jobs into one flow for users of Claude Code and Cowork. It ships in the partner-built Apollo plugin in the anthropics/knowledge-work-plugins repository on GitHub, it is named `sequence-load`, and users run it with the command `/apollo:sequence-load`.